A CFO reviewing proposed matches wants each payment named in a way he recognizes, without database numbers that mean nothing to him.

The `tres-invoice-bill-matching` skill, in the TRES Finance plugin for Claude Code, makes this a rule: Claude is never to show internal IDs like `subTxId` to the user, because they are meaningless to them. The `subTxId` identifies the sub-transaction, the part of a TRES ledger transaction that is being matched to an invoice or bill. Claude still needs it, so the skill has Claude hold it internally for the mutation that applies the match, which runs only after the user's explicit yes.

In all user-visible output, Claude refers to the transaction by its hash, the identifier that users recognize. In candidate lists the hash appears truncated, as in `0xabcd…1234`.